**Worked example: initializing a device protocol**

Suppose a user of the clinical-trial-protocol skill (from Anthropic's anthropics/healthcare repository) starts a protocol for a device named "CardioSync Pacemaker" and skips the optional upload of a custom protocol template.

The skill's initialization step first has Claude turn the name into a file-safe identifier by lowercasing it, replacing spaces with hyphens and removing special characters. The result is `cardiosync-pacemaker`. Under the same rules, the drug name "Pembrolizumab" would become `pembrolizumab`.

Next comes `waypoints/intervention_metadata.json`. This excerpt shows the seven fields that describe the intervention, meaning the device or drug being studied, followed by the template object. Placeholder text stands in for the user's answers.

```json
{
  "intervention_id": "cardiosync-pacemaker",
  "intervention_type": "device",
  "intervention_name": "CardioSync Pacemaker",
  "intervention_description": "User-provided description",
  "indication": "User-provided indication/intended use",
  "target_population": "User-provided target population",
  "special_considerations": "User-provided considerations (if any)",
  "user_provided_template": {
    "provided": false,
    "notes": "Any notes about the template source"
  }
}
```

For a pharmaceutical, `intervention_type` would be "drug". Because no template was uploaded, `provided` is `false`, and the object's `file_path` and `file_name` fields are omitted.

Finally, the skill tells Claude to display a confirmation that states the name, the type and the saved path:

```
✓ Intervention metadata initialized: CardioSync Pacemaker
✓ Intervention Type: Device
✓ Metadata saved to: waypoints/intervention_metadata.json

Ready to begin clinical protocol development.

Next Steps:
  1. Run Step 1: Research Similar Protocols
  2. Or run the full orchestrated workflow (main clinical-trial-protocol)

To proceed with protocol development, invoke the full orchestrator.
```

The user can then either run the research step or start the full orchestrated workflow.